`aws bedrock start-trusted-access-program-account-application` requests access to zero data retention (ZDR) for end customers, the customers your company serves, for one AWS account on Amazon Bedrock. Run it with the program identifier `anthropic-zdr-platform`:

```bash
aws bedrock start-trusted-access-program-account-application \
  --program-identifier anthropic-zdr-platform \
  --region us-east-1
```

The response includes an `applicationToken`. A `ResourceNotFoundException` means that AWS doesn't offer the program to this account, and the next move is to send the AWS account ID to your Anthropic account team.